Word reaches Bea, a sales operations lead, that her Enterprise organization will start clearing Slack sessions with Claude after 90 idle days. She fears losing a pricing page Claude published and the notes it keeps about her channel.

The setting is **Retention period for Claude Tag sessions**. After an organization sets 30 days or more, it can delete sessions inactive for longer than that period, along with their transcripts. Some sessions are kept longer.

It includes archived sessions, sessions that use a member's personal connectors, and sessions that other deleting actions leave in place. It doesn't delete chats, projects, other sessions, memory, or the artifacts a session published.

Bea's pricing page is an artifact and the notes are memory, so this setting leaves both. The page still follows her organization's retention rules for shared artifacts.